**Why `tool_result` content stands alone in MCP sampling**

The tool result message constraint in Model Context Protocol (MCP) sampling says that a user message holding `tool_result` blocks holds no other content type. It exists for compatibility: some LLM provider APIs use a dedicated role for tool results, such as OpenAI's "tool" role and Gemini's "function" role. Sampling, the feature that lets a server ask the client for an LLM completion, is deprecated as of protocol version 2026-07-28. New implementations SHOULD NOT adopt it, and existing ones SHOULD migrate to direct LLM provider API integration.